**Q: A plugin marketplace I'd already added to Claude Code stopped loading after an update. I thought name checks would only affect new additions?**

If the marketplace's name imitates a reserved marketplace name, the check reaches existing ones too. Claude Code 2.1.280 (September 22, 2026) changed two things about such marketplaces: they are refused when someone tries to add them, and any that had been added earlier stop loading. Having added the marketplace before that release gives it no exemption. Compare its name against that condition first, and run `claude --version` to confirm whether your installation is at 2.1.280 or later.